**Q: I've got an MCP server on a little box on my home network, plain `http://`. OAuth sign-in from Claude Code fails. Shouldn't a local network address count as safe?**

It doesn't count. On the v2 client runtime (the only runtime in Claude Code v2.1.323 or later) and outside compatibility mode, Claude Code sends Model Context Protocol (MCP) OAuth credentials only to a token endpoint that is served over HTTPS or sits at `localhost`, `*.localhost`, `127.0.0.1`, or `::1`. An `http://` token endpoint anywhere else, a local network device included, makes sign-in fail.

Serving the token endpoint over HTTPS satisfies the check. Compatibility mode (`MCP_SDK_GENERATION=v1`) permits such `http://` endpoints, but your credentials can then cross the network unencrypted.